**Reaching a skill's bundled files from any working directory**

A script shipped alongside a Claude Code skill's `SKILL.md` needs a path that holds wherever the working directory happens to be. Bash injection commands get such a path from `${CLAUDE_SKILL_DIR}`, which Claude Code replaces with the folder holding `SKILL.md`. A bundled script is then written as `"${CLAUDE_SKILL_DIR}/scripts/render.sh"`. Plugin authors should note the scope: for plugin skills the variable points at the skill's subdirectory inside the plugin. The plugin's installation directory has a separate variable, `${CLAUDE_PLUGIN_ROOT}`.